**I was added to our Claude Console organization as a "User" and I can't find API keys anywhere. Is something broken?**

Nothing is broken; that is how the User role works in the Claude Console. Someone with the User role can only use the playground and view MCP tunnels. API keys, usage logs, and billing details are all hidden from this role.

If your work requires API keys, you need a role that can manage them, such as Limited Developer or Developer, both of which can also view usage and cost data. Ask an Admin in your organization, since Admins manage users and their role assignments.